**Q: I heard a legal AI company said Brazilian law firms often need client data kept in-house, and that this is why it's interested in AWS AI Factories. Was that Forlex?**

A: Yes. Forlex, which builds AI for the legal sector, was quoted in Anthropic's announcement of Claude via AWS AI Factories. According to Forlex, law firms in Brazil face strict professional confidentiality obligations and data protection rules, so many need sensitive client data to stay within their own data centers. Forlex said AWS's expertise in deploying and operating AI Factories makes it "a natural next step in our partnership," one that lets the company scale with confidence and "bring frontier AI like Claude to high-stakes legal work without compromising data sovereignty."